**What's the `ant` command for adding a `wag` credential to a vault?**

Use `ant beta:vaults:credentials create`. A `wag` credential sets up workload authorization grants, the Claude Managed Agents beta (available by request) that lets an agent call an MCP server under its own identity.

```bash
ant beta:vaults:credentials create \
  --vault-id vlt_011CZkZDLs7fYzm1hXNPeRjv \
  --display-name Tickets \
  --auth '{type: wag, mcp_server_url: "https://mcp.example.com/mcp", scope: "tickets:read"}'
```

Replace the vault ID, server URL, and scopes with your own. Keep `auth` in the `--auth` flag and don't send it through standard input, because some `ant` releases silently drop `scope` when it arrives that way.